**Q: Besides numbers, what qualitative stuff does datapack-builder capture up front?**

Step 1.5, "Note key context," handles that. It closes Phase 1 (Document Processing and Data Extraction) of the datapack-builder skill, which belongs to the Investment Banking plugin in Anthropic's financial-services GitHub repository. At this step Claude is told to record five kinds of information: the transaction structure and rationale, the management team's background, the investment highlights found in the input materials, risk factors and considerations, and any data gaps or inconsistencies. All of this is noted before the workflow moves on to normalizing the data and building the Excel workbook.